**Is `computer_20251124` only for the Claude 4.x generation? I figured anything numbered 5 would refuse it.**

Several 5-series models take it. This beta version of the Claude computer use tool works with Claude Opus 5, Claude Sonnet 5, Claude Fable 5.1, Claude Fable 5, Claude Mythos 5.1, and Claude Mythos 5. From the 4.x line, it works with Claude Opus 4.8, Opus 4.7, Opus 4.6, Opus 4.5, and Claude Sonnet 4.6. Every request needs the `computer-use-2025-11-24` beta header. Two cautions apply. Claude Opus 4.5 is deprecated on Anthropic-operated platforms. Some models, such as Claude Opus 5.5 on the Claude API, accept only `computer_toolset_20260801` and return a 400 error for earlier versions.